An HR business partner at a company with staff in several states fields a steady mix of questions from managers: whether a role owes overtime, how breaks work, what leave applies, when a departing employee gets a last check. General answers do not help her, because each manager works in a particular place.

The wage-hour-qa skill is built for these questions. It belongs to the employment-legal plugin in Anthropic's GitHub repository anthropics/claude-for-legal and provides jurisdiction-aware wage/hour and employment Q&A covering classification, overtime, meal and rest breaks, leave and final pay. Each answer is given for the specific state or country involved. The controlling rule is researched and cited rather than stated from memory. As with every output of the plugin, the result is a draft for attorney review, not a legal conclusion.